# Referencing an MCP server by URL or by name

The file `mcp-servers.md` belongs to the cowork-plugin-customizer skill in the cowork-plugin-management plugin of Anthropic's anthropics/knowledge-work-plugins repository. It covers finding and connecting MCP servers (connectors) during plugin customization with the tools `search_mcp_registry` and `suggest_connectors`, and it describes two ways for a plugin's config to refer to a server in the MCP directory.

Both start from a search result. Every `search_mcp_registry` result has a display `name`, a one-line `description`, a `tools` list of tool names, an endpoint `url` meant for `.mcp.json`, a `directoryUuid` for `suggest_connectors`, and a `connected` boolean showing whether the user has the MCP connected.

| | By URL | By name |
|---|---|---|
| Applies when | The directory entry has a `url` | The entry has no `url` because the endpoint is dynamic |
| Endpoint comes from | The `url` field of the search result | The admin, when connecting the server |
| What the config needs | That `url` | A server name that matches the directory entry name |

The skill states that a name match is treated the same as a URL match.

Config files may be wrapped or unwrapped. The skill's wrapped example references a server by URL:

```json
{
  "mcpServers": {
    "github": {
      "type": "http",
      "url": "https://api.githubcopilot.com/mcp/"
    }
  }
}
```

Bundled servers raise a separate question about location. When the `mcpServers` field in `plugin.json` points only to `.mcpb` files (bundled servers), the skill says to create a new `.mcp.json` at the plugin root for the configuration.